**Q: I uploaded my prospect's statements myself instead of having Claude search my tools. Doesn't that mean the CRM never gets checked?**

It still gets checked, just later. In Anthropic's Claude for Financial Advisors plugin, Step 1 of the prospect-intake skill lets you either upload files or have Claude look in connected tools. If you chose to upload, the CRM step (Step 5) begins with Claude looking for a CRM's tools, the same way it would have in Step 1. Where a CRM is connected, Claude searches it for the prospect and confirms the match. When there are two CRMs, it also asks which one is your book of record. That search and that confirmed contact are then what the rest of the CRM step works from.